**Nothing has changed after ten minutes**

An accountant finished bringing his context over from another AI service, opened Claude's settings ten minutes later, and saw none of the new information. He suspects that the transfer failed. His firm's Team organization uses Claude's legacy memory experience, which he can identify because **Memory** appears in **Settings > Capabilities**.

The delay doesn't by itself show a failure. In the legacy memory experience, which a small number of Team and Enterprise organizations still use, updated memory appears within 24 hours once an import is complete. He can check later by going to **Settings > Capabilities** and clicking "View and manage memory." If items are still missing after that time, the reason may be that memory imports are experimental and Claude may not always incorporate imported memories successfully.